Claude Code 2.1.32 is the release of Anthropic's agentic coding tool that made the Claude Opus 4.6 model available. Its changelog entry reads "Claude Opus 4.6 is now available!" The same version introduced automatic memory: from 2.1.32, Claude in Claude Code records memories as it works and recalls them, both automatically.